When a code extracted from a clinical note could not be confirmed, because MCP was unavailable or returned no match, the reviewer sees `⚠ unvalidated` beside it, whereas a code confirmed via MCP shows `✓ validated`. An out-of-bounds number is labelled `⚠ range`, and a plain `✓` says only that the field is populated. These markers belong to the status column of the review table produced by clinical-note-extract, the extraction skill in Anthropic's healthcare plugin on GitHub (anthropics/healthcare).